**Why two checks in the refresh code can't be swapped**

Most refusals of a first token refresh leave the refresh token usable, so Anthropic's Python sample for Linked billing, in the Claude Platform OAuth beta, responds by restoring the unheld tokens. One refusal says to stop sending the token instead. If the general non-`200` branch ran first, it would clear the hold and a later scheduled run could send that token again. The sample inspects the response body beforehand, stores `replace(held, hold_reason="invalid_grant")`, and raises `RefreshOnHoldError` whenever the body's `error` field is `invalid_grant`.